**Q: Anything in Anthropic's knowledge-work-plugins sales plugin that tells me why we keep losing deals?**

Use `win-loss-review`. That skill looks at recently closed deals and finds patterns across them: where deals are lost, which objections come up commonly, and what wins. It sits in the plugin's "Pipeline and forecast" group of skills.

Its scope is closed deals viewed together. For a deep look at one opportunity, with a health score, risks, qualification gaps and next actions, the plugin has a separate skill called `deal-review`.